**Access Transparency turned itself on for my workspace. How do I disable it?**

You can't. On Claude Platform on AWS, turning on Enterprise Frontier Safeguards (EFS, in beta) for a workspace also turns on Access Transparency for that workspace, unless it was on already, and once on it can't be turned off. Access Transparency records Anthropic personnel access to the data it covers.

It also depends on the Compliance API. With the Compliance API off, Access Transparency can't turn on, and Anthropic refuses the EFS save. Before enabling EFS on another workspace, check the **Compliance API** toggle on the Compliance page in the Claude Console. Different Access Transparency rules apply in an organization that carries your customers' traffic if you offer EFS to your customers.